# Note for Owners: organization controls that block Claude Code scheduled tasks

Cloud scheduled tasks in Claude Code, currently in research preview, run a saved prompt in the cloud, and members create them in the CLI with `/schedule`. Several organization-level controls can stop them, and each one looks different to the member who runs into it.

**The Scheduled tasks toggle (Team and Enterprise).** It lives at **Organization settings > Capabilities > Remote sessions**. While it is off, `/schedule` is unavailable, and nothing in a member's local configuration overrides that. An Owner has to turn it on. Before v2.1.227, the command still appeared with the toggle off, and claude.ai rejected the task when Claude tried to create or run it.

**The cloud sessions policy.** `/schedule` requires cloud sessions. When organization policy disables them, the member sees `Cloud sessions are disabled by your organization's policy`. Versions before v2.1.268 returned `Unknown command: /schedule` instead, so a report with that wording from an older CLI may trace back to this policy.

**Custom roles (Enterprise).** In an organization that manages access through custom roles, a member needs at least one role with the scheduled tasks permission under **Remote sessions**. Without it, `/schedule` is unavailable. An Owner fixes this by adding the permission to one of the member's roles.

**Policies that block a run.** An existing task can show this warning under **History**: "The last run was blocked because it couldn't access something it needs, or your organization's policy doesn't allow it." The member should first verify that their GitHub access covers the task's repositories. If it does, the question goes to an Owner of the Claude organization, who can say whether a policy blocks the task.